**Is Linked billing's testing stage a free sandbox?**

*My app's status in the Claude Console says **Testing**, so I figured the requests are simulated and nobody gets charged.*

Real money moves during testing. When you bill a request to a test user's organization, Anthropic charges that organization just as it would charge any customer of your Linked billing app. The **Testing** status means you haven't published the app, and it doesn't waive charges. Tell your test users this before they link an organization. Each person who links while the app isn't live must also set a monthly spend cap of $50 USD or less. Linked billing is part of Claude Platform OAuth, which is in beta.